**The two shapes of `checkout`**

`checkout` belongs to a `github_repository` entry in a session's `resources` list in Claude Managed Agents (beta). It takes either `{type: "branch", name: "..."}`, which identifies a branch by name, or `{type: "commit", sha: "..."}`, which identifies a commit by its SHA. When the field is omitted, the repository's default branch is used.

```json
"resources": [
  {
    "type": "github_repository",
    "url": "https://github.com/owner/repo",
    "authorization_token": "ghp_...",
    "checkout": { "type": "branch", "name": "main" }
  }
]
```